**Does it matter which LiteLLM route I use for Claude with long thinking?**

*I assumed the routes were interchangeable, so we went with the OpenAI-style one. Thinking text is never shown in our product.*

The route matters for timeouts. During thinking, the Claude API keeps the stream open with empty events, such as empty `thinking_delta` events. LiteLLM's OpenAI-format routes, `/chat/completions` among them, drop those events. Your client then sees silence, and long thinking can trigger a timeout. Not displaying summaries doesn't protect you from this.

Switching to LiteLLM's `/v1/messages` route avoids the problem, and so does raising your client's timeout. On a LiteLLM proxy, a third option is setting `sse_keepalive_ping_interval_seconds` to `15` under `litellm_settings`.